Tool isolation inside a self-hosted sandbox means keeping one tool execution apart from another, and in Claude Managed Agents (beta) it is entirely your responsibility. Anthropic secures the parts it runs: session and work queue integrity, multitenant isolation, and agent-context minimization. Its security boundary stops at the sandbox. Within the sandbox, tools run with whatever permissions your process has, so apply least privilege to the process user and mount only the directories that your tools require.